**Q: We run Claude Code on self-hosted runners. If a subagent gets picked up again by a different process, does it find out that the files it edited earlier might not be there?**

It does, as of Claude Code 2.1.333 (November 30, 2026). That release added a notice for self-hosted runners: a subagent resumed by a new Claude Code process is told that earlier unpushed file changes may be gone. The notice applies on any runner, and it is given one time.

The wording is "may be gone," so it is a warning about possible loss and not a statement that the changes were lost. It concerns file changes that had not been pushed when the new process resumed the subagent.